# Troubleshooting Workspace setup in the Claude API

These entries cover the beta endpoint `POST /v1/organizations/workspaces` (Create Workspace) and the Workspaces that it produces.

**On Claude Platform on AWS, the request that sets `external_key_id` returns an error.** `external_key_id` attaches a customer-managed encryption key (CMEK). This platform validates the key against the Workspace at attach time, so a key-policy problem surfaces as an error on that same request. Review the key policy. Also confirm that the value is the AWS KMS key's ARN and that your organization's own key is a single-Region key in the Workspace's Region.

**The organization's KMS key belongs to another AWS account.** On Claude Platform on AWS, a key outside the Workspace's AWS account can be attached only by updating an active Workspace. Create the Workspace without the key first.

**The External Storage has no `estrg_` ID.** An entry of `type: "external"` in `inference_data_privacy` takes an `external_storage_id`, which normally starts with `estrg_`. Through Claude Platform on AWS, storage with `provider_config.type` equal to `aws` uses its bucket ARN instead. `<partition>` is the partition of the bucket's region:

```json
{ "type": "external", "external_storage_id": "arn:<partition>:s3:::<bucket_name>" }
```

**Inference requests through the Workspace are rejected after `user_profile_id` was set.** Each request must name the attached user profile; naming none or another one is rejected. The fix belongs in the requests, because the profile can't be replaced or removed. Deleting the profile is possible only after every Workspace that has it is archived.

**Human review needs to be turned off.** `inference_data_privacy.human_review` takes a `type` of `"enabled"` (the default) or `"disabled"`, and `disabled` needs Anthropic's approval. Any use of `inference_data_privacy` requires `efs-2026-10-01` in the `anthropic-beta` header.